Three commitments shape how code gets written in an AI-native process. Implementation waits until a plan has been accepted. What the organization knows is turned into files that the agent reads. Guardrails are executed as code instead of depending on people's habits. Anthropic states these as the basis of the Build stage, the third of six stages in "The AI-native SDLC playbook," written by Louis Claxton and dated August 21, 2026.